GitHub access is the Claude Managed Agents feature for sessions that work on code hosted on GitHub. It has two parts with different jobs. Repositories can be mounted in the session's sandbox, the environment where the agent's tool calls run. Pull requests are handled through the GitHub MCP server, which the session can use.